Jotform App Builder, the connector for building and managing no-code apps in Claude, provides nine tools. Its Claude marketplace listing gives their names as follows:

```
send_feedback
create_app
edit_app
search
list_submissions
fetch
download_app_mobile_export
get_teams
mcp_app_request
```

The listing presents these names under its "Tools" heading without an individual description for each one.